Status `0` from `axt-verify` says only that nothing failed during a check of the Access Transparency transparency log (beta). Events served without `transparency_log_leaf_index` are reported as not logged and leave the status at `0`, as do pending events in `run`. A missing index is expected in two situations: your organization was not enrolled in Access Transparency at the time, or the event was recorded before your log was created. Read the not-logged list in the summary or the `--json` output to spot any event outside those cases.